Calling a service's API directly leaves work on the developer's desk: before Claude can use that service, someone on the team must write the tool schemas and implement the functions. The time-saving alternative is to receive those schemas and functions predefined from a server that wraps the service. That alternative is an MCP Server, part of the Model Context Protocol (MCP).